`expired_token` is the polling error in Zoom's Device Authorization Flow that means the device code is no longer valid. A device code expires in 15 minutes, so the user has to finish authorizing quickly, and after expiry the whole flow must be restarted. The partner-built Zoom plugin (anthropics/knowledge-work-plugins) stops polling at that point and rejects its promise:

```javascript
if (errorCode === 'expired_token') {
  // Device code expired (15 minutes), restart flow
  reject(new Error('Device code expired. Please restart authorization.'));
}
```